**I've been on Claude Sonnet 4.6 for a while and I'm curious: has the hidden tool-use prompt shrunk or grown in the later Sonnet versions?**

It has shrunk. When a Claude API request provides at least one tool, the API adds a system prompt that enables tool use. With `tool_choice` set to `auto` or `none`, that prompt is 497 tokens on Claude Sonnet 4.6, 354 on Claude Sonnet 5, 286 on Claude Sonnet 5.5 and 285 on Claude Sonnet 5.6.

For `tool_choice` values of `any` or `tool`, the count is 589 tokens on Claude Sonnet 4.6 and 474 on Claude Sonnet 5. That comparison ends there, because no `any`/`tool` count is listed for Claude Sonnet 5.5 or Claude Sonnet 5.6.